An engineer at a small scheduling company wants customers to see and use a live calendar from his product inside their Claude conversations, the way Asana boards and Amplitude dashboards appear there. He doesn't know which technology makes that possible.

The technology is MCP Apps, the open-source extension to the Model Context Protocol (MCP) that powers interactive apps. What he wants to build is an interactive connector: a Claude connector that renders a live interface in the chat instead of returning text-only responses. As its developer, he chooses which views and actions the connector supports, and he is responsible for the content it shows.

He should plan for extra work before submitting it to the Connectors Directory. A developer building their own interactive connector for Claude must meet additional design, security and testing requirements.